`client.organization.federation.rules.workspaces` is the Anthropic Python SDK resource for the workspaces of a federation rule. Its `list(federation_rule_id, **params)` method calls GET /v1/organizations/federation_rules/{federation_rule_id}/workspaces and returns `SyncPageCursor[FederationRuleWorkspace]`. Its `add(federation_rule_id, **params)` method calls POST on the same path, adds a workspace to the rule and returns a `FederationRuleWorkspace`. In the code, `client` is the SDK client and `params` is a dictionary of request parameters.

```python
page = client.organization.federation.rules.workspaces.list(federation_rule_id, **params)
added = client.organization.federation.rules.workspaces.add(federation_rule_id, **params)
```